**How to call the Claude API from curl with your `ant` CLI login**

The `ant` CLI is the command-line tool for Claude Platform. Once you have signed in with `ant auth login`, the same credentials can authenticate requests that you send with `curl` or any other HTTP client. The steps below send one message to the Messages API this way.

1. Get the token. `ant auth print-credentials --access-token` writes out the access token of the CLI's active profile.
2. Put the token in the `Authorization` header as a bearer token, meaning that the header value is the word `Bearer`, a space, and then the token.
3. Let the shell fill in the value. Wrapping the command in `$(...)`, known as command substitution, runs it and inserts its output into the header, so there is nothing to copy by hand.

Together, the steps produce this request to `claude-opus-5-6`:

```bash
curl https://api.anthropic.com/v1/messages \
  -H "Authorization: Bearer $(ant auth print-credentials --access-token)" \
  -H "anthropic-version: 2026-10-21" \
  -H "content-type: application/json" \
  -d '{
    "model": "claude-opus-5-6",
    "max_tokens": 256,
    "messages": [{"role": "user", "content": "hi"}]
  }'
```

Three headers are present: `Authorization` carries the token, `anthropic-version` is set to `2026-10-21`, and `content-type` declares a JSON body. The body names the model, sets `max_tokens` to 256, and holds a single user message. Keep the double quotes around the `Authorization` header, because the shell performs command substitution inside double quotes and does not perform it inside single quotes.